A municipal recycling service is building a "which bin does this go in" assistant and has not yet decided how SPIRE's signed identity token (the JWT-SVID) will reach the Anthropic SDK. The team cares about two things: how much code it writes and how many processes it runs.

Workload Identity Federation for the Claude API offers one option for each preference. With a file, spiffe-helper keeps the JWT-SVID current and the SDK reads it. This takes the least code and works in every SDK language.

With a token provider, the application gives the SDK a function that fetches the JWT-SVID from the SPIFFE Workload API, so spiffe-helper is unnecessary. Two conditions apply. The language needs a Workload API client library, and the mature ones are py-spiffe for Python and go-spiffe for Go. The Java SDK accepts no token provider, so Java must use the file.